**Q: My system prompt, tool definitions and CLAUDE.md are identical on every turn. Do I need to wire up prompt caching myself in the Claude Agent SDK so the repetition costs less?**

You don't. The Agent SDK automatically prompt-caches content that stays the same across turns within a session. That covers the three items you named: the system prompt, the tool definitions and CLAUDE.md. Caching reduces cost and latency for those repeated prefixes.

The cached content is still part of the context window, which is the total information available to Claude during the session. Reuse across separate sessions is its own matter, since a custom system prompt or `append` text can affect cache reuse there.